A volunteer who runs a community choir from an MSN address wants help emailing singers, moving rehearsals and cleaning up old files.

With a personal Microsoft account (Free, Pro, Max and Ultra plans), Claude's Microsoft 365 connector includes write tools, which take actions instead of only reading. They are on unless turned off under Tool permissions. When asked, Claude can:

- draft, send and organize email, including managing categories and moving messages to Deleted Items
- create, update and delete calendar events, and send invitations to attendees
- create, update, rename, move and delete OneDrive files, with deleted files going to the recycle bin

Two limits affect him. Write tools are subject to per-user limits, and they don't currently support attachments, so Claude can't send, forward or draft emails with attachments. He will need to send the email carrying the sheet music himself.